An old bug ticket at a car-rental company reads "ArgumentError when the damage-report agent starts." Someone commented out one line of Ruby at the time, the line that kept long conversations short. The team now wants that behavior back.

The line was the tool runner's `compaction_control:` option. It stopped working in v1.74.0 of the Ruby SDK, where passing it raised an `ArgumentError`, and the SDK version for Claude API version `2026-10-21` removes it altogether.

Server-side compaction, in which the API itself summarizes the conversation, takes over. It needs a beta and a context-management edit:

```ruby
runner = client.beta.messages.tool_runner(
  # ...
  betas: ["compact-2026-01-12"],
  context_management: {
    edits: [{type: :compact_20260112, trigger: {type: :input_tokens, value: 100_000}}]
  }
)
```

The trigger's `value` plays the part that `context_token_threshold` once did. Pick a number of at least 50,000 tokens.